**Q: If agents can work on their own for long periods, what changes financially for software teams and founders?**

Anthropic's 2026 Agentic Coding Trends Report predicts that long-running agents will change the economics of software development. When agents can work autonomously for extended periods, projects that were formerly non-viable become feasible. The report also points to technical debt that accumulated for years because no one had time to address it, and it expects agents working through backlogs to eliminate that debt systematically. For founders, it forecasts a faster path to market, with entrepreneurs using agents to go from ideas to deployed applications in days instead of months.